**Q: I tuned a system prompt against my eval on one Claude model. We'll also use it with a different model. Surely a better prompt is better everywhere?**

That assumption isn't safe. Failures are model-dependent, so a win measured on one model doesn't transfer to another by default. An eval hill-climb, where you change a Claude-powered app round by round against a fixed eval, responds to the failures of the model it ran on.

If the artifact you improved will serve more than one model, add a second-model check before recommending it. Re-run the winning version once on each of the other models, and put per-model numbers in the final report. The check applies only when several models will use the artifact.